**Q: I'm nervous about a `*` domain entry in Claude Tag. Could our Datadog key get sent to some random site?**

No. A `*` entry, which allows every host for requests going through Agent Proxy, never has a credential attached to it. A connector's credential, such as that Datadog API key, continues to be sent only to the allowed websites configured for that connector.

What changes is unauthenticated traffic. While `*` is active, a request that the entry permits, aimed at a host no connector covers, passes through carrying no credential. There is one more case to know about: requests to the hosts of a federated connection can also get through without a credential.